"Newer must mean cheaper" is the rule a game studio uses when budgeting for its automated patch-writing agent, which runs on Claude Opus 4.8. The finance sheet already assumes savings from a switch to Claude Opus 5.

That assumption needs a test. In Anthropic's coding tests most upgrades cost less per solved task, but this one did not. On Anthropic's 478-problem subset of the SWE-bench Pro coding benchmark, with each model at its shipped defaults and costs priced as a customer is billed, Claude Opus 5 solved 12 more points of tasks than Claude Opus 4.8 and cost 21% more per solved task.

Before switching, the studio should run both models on its own patch requests and divide spend by the number of tasks solved. On the benchmark, this upgrade bought quality at a higher unit cost, so the budget should allow for that outcome.